**Where does `EnvironmentWorker.handle_item()` look for IDs and credentials when I leave them out? I want the exact order for a self-hosted Claude Managed Agents worker.**

The method, which services one already-claimed work item, has three sets of fallbacks:

- **IDs:** `ANTHROPIC_WORK_ID`, `ANTHROPIC_ENVIRONMENT_ID` and `ANTHROPIC_SESSION_ID`.
- **Environment key:** the worker's own `environment_key` first, then `ANTHROPIC_ENVIRONMENT_KEY`.
- **Per-session secret:** `ANTHROPIC_WORK_SECRET`.

A key set on the worker object therefore takes priority over the environment variable. Because of these fallbacks, `.handle_item()` (`.handleItem()` / `.HandleItem()` in other SDK languages) can be called with no arguments inside a container started through `ant beta:worker poll --on-work`.